Your integration may never have deleted a file, and yet the Claude Compliance API can stop finding it. A user deleting the chat in claude.ai can account for a lost file or artifact. More generally, a retention policy may have removed the content, or a Compliance API delete call did, with no way to reverse it. The usual signal in all of these cases is a 404 on the previously known ID.